**Q: I came across something called FDE App in the Claude marketplace. What is it supposed to do?**

FDE App is a plugin listed in the Claude marketplace at claude.com/marketplace/plugins/ai-operations-consultant. Its listing presents it as "a Forward Deployed Engineer in your own Claude or Codex", and the letters FDE come from that job title. According to the listing, the plugin works on a company's operations in three broad moves. It maps how the company really runs, it ranks the things that slow the company down, and it plans, values and rolls out improvements. The URL slug is ai-operations-consultant, while the name shown on the listing is FDE App. The listing names both Claude and Codex as places where it runs.